**I've been assuming Anthropic builds a separate agent for each field, one for coding, another for finance and so on. Is that still how it works?**

No. In its January 22, 2026 article on Agent Skills, Anthropic said it used to think that way: a coding agent, a research agent, a finance agent and a marketing agent each seemed to need its own tools and scaffolding. According to Anthropic, the industry initially embraced that model of domain-specific agents. As models improved in intelligence and agent capabilities progressed, Anthropic came to see code as an interface through which agents can do almost any digital work, and less as a single use case. It said it now builds general agents that work through code instead of one agent per domain.